**Is there a ZoomInfo plugin for Claude, and what does it actually do?**

Yes. The ZoomInfo plugin is listed in the Claude plugin marketplace on claude.com. It lets Claude search companies and contacts, enrich leads, find lookalikes, and get AI-ranked contact recommendations from ZoomInfo. Beyond those individual tools, the plugin includes pre-built skills, each of which chains multiple ZoomInfo tools together into a complete B2B (business-to-business) sales workflow. A single skill can therefore carry a job through several tool calls, such as researching an account or preparing for a meeting. Using the plugin requires a ZoomInfo account.